**Q: Quick shortcut for eval cost: character count divided by some constant, times an average price. Close enough for ranking two Claude API variants?**

No. Token estimates from string length are off by enough to reverse a cost comparison, so you could pick the more expensive variant while believing it is cheaper. Take the real counts from the `usage` block of each Claude API response and store four numbers per row: input, output, cache-read and cache-write tokens. Price them at the rates of the model that the row actually used, cache rates included. Never apply one flat assumed rate. The price of a cache read differs by model, so no single figure covers every row.